A museum's ticketing developer forgot to register her organization's issuer URL, so the authorization server refused her agent. She has fixed the registration, yet brand-new sessions still can't reach the ticketing MCP server right away.

This is expected with workload authorization grants, the by-request beta in Claude Managed Agents where Anthropic signs a grant identifying the agent and exchanges it for an access token. The ordinary retry is to send the session another message. After a refused grant, though, Anthropic backs off before sending the next one, and opening a new session doesn't bypass the wait.

To have a new token requested immediately, she replaces the `wag` credential. She writes down its current values, archives or deletes it, and creates a new credential with the same settings. Recording comes first because archiving clears `scope`, `aud_tenant`, and `issuer`.